Verifying an agency's email domain in Claude for Government requires publishing a DNS record, a job for the agency's DNS administrator. The tenant administrator obtains that record by entering the unverified domain, starting with the one from their own email address, and selecting Claim. When the record has gone live, selecting Verify now completes the check. All of this happens on the Domains step of the setup wizard.